**I'm new to this and I've never written a database query in my life. Someone told me I could just type a normal sentence to the Carbon Arc MCP Server and get a table back. Is that actually how it works?**

Yes, that matches how the Carbon Arc MCP Server is presented in its Claude marketplace listing. The first of its core functions is asking questions in natural language and receiving structured data tables in return. Carbon Arc's own example question is "Show me Walmart's 2025 credit card spend," an everyday sentence that names a company, a year and a metric. The answer arrives as a structured table, drawn from the proprietary data that the server provides access to.